Yusuf, a medicinal chemist, had a folder mixing a receptor model with a batch of candidate compounds, and he wasn't sure which files Claude could display or what he could do with each.

Claude Science has separate interactive viewers for the two kinds of file, both used on a computer. The viewer for proteins and other 3D structures opens `.pdb`, `.cif`, `.mol2` and `.xyz` files. In it Yusuf can rotate the receptor, change how it is styled, and locate residues in its sequence. His compounds belong in the small-molecule viewer, which takes `.mol` and `.sdf` files and lets him compare their drawings, formulas and weights. If a file is larger than 10 MB it opens as text, and he would ask Claude for a smaller one.